Where do the vectors come from in a semantic search feature built around Claude? They cannot come from Anthropic, which has no embedding model among its offerings. Turning text into embeddings (numbers that capture meaning well enough to compare passages) therefore requires a third-party provider working alongside Claude Platform. One company that supplies them, with a broad range of models and capabilities, is Voyage AI by MongoDB.